**Halfway through a long Claude Managed Agents session, can I switch it from "global" to "us"?**

You can't. The `inference_geo` pin, which selects the geography serving the agent's model requests, is fixed for a session's lifetime and can't change mid-session.

There are two places to decide it. One is the agent's `model` object. The other is a `model` override at session create, which sets or clears the pin for that one session. An override that sets it looks like this:

```json
{"id": "claude-opus-5-6", "inference_geo": "us"}
```

An override that omits `inference_geo` clears the agent's pin for that session, since the override replaces the `model` object in full. To get `"us"` in your case, create a new session with that pin in place from the start.